Batch processing, token counting and client-side fallback each conflict with `fallbacks`, the field with which the Claude API's server-side fallback beta retries refused requests on another model. Batch processing doesn't accept the field. Token counting doesn't accept it either, so count with each model's ID. Combining it with client-side fallback makes the SDK raise an error; send `fallbacks` from a client with no middleware.